Linked billing on the Claude Platform (beta) gives customers controls over what third-party platforms can bill to their organization. A customer can set a monthly spend limit for each platform, or a default limit that applies to each one. Console shows spend for every linked platform, and the customer can unlink at any time, directly from Console.